**Step two can't find what step one built**

A genealogy service runs a two-step job: Claude first merges census rows into one table on disk, then a second request asks for a family chart from it. The table is gone by the second request.

With the code execution tool, each request gets a new container (the sandbox holding the files) unless an earlier one is named. When Claude runs code, the response carries a top-level `container` object with an `id` and an `expires_at` timestamp. Send that `id` as the top-level `container` parameter. In the Python SDK, where `first` is the earlier response:

```python
second = client.messages.create(
    model="claude-opus-5-6",
    max_tokens=4096,
    container=first.container.id,
    messages=[{"role": "user", "content": "Chart the family in /tmp/merged.csv"}],
    tools=[{"type": "code_execution_20250825", "name": "code_execution"}],
)
```

Referencing an expired container returns an error; resend without `container` to get a new one.